**Q: What happens when a plugin's hook is the one asking for permission in Claude Code? Who can wave that through?**

An ask made by a hook names its plugin in the `plugin` field. That name is the engine's word and never the hook's, and no classifier's allow settles such an ask. Where the sec-default mod is seated, it can rerun `tool.check` past the user tier, the tier that holds the plugins a person installs. That run holds no person's plugin, so any plugin named there is a built-in or an organization's. Its ask holds, and a person's plugin can neither allow it nor reword it.